**Q: Is Claude Mythos 5.2 the more powerful version of Claude Fable 5.2? I assume I need to upgrade to it for the best results.**

That assumption is wrong: the two models have the same capabilities. What separates them is who can use them.

Claude Fable 5.2 (`claude-fable-5-2`) is open to all customers on the Claude API. Claude Mythos 5.2 (`claude-mythos-5-2`) is available to organizations that have been verified through one of Anthropic's verification programs, for example the Cyber Verification Program. If your organization hasn't gone through such a program, use `claude-fable-5-2` on the Claude API, which matches Claude Mythos 5.2 in capability.